How long a bearer token for Claude in Amazon Bedrock keeps working tells you which type it is. Picture a token generated in an AWS session that ends three hours later: if the token stops then, well before the 12-hour ceiling, it is a short-term Amazon Bedrock API key, which ends at whichever limit arrives first. A token that runs until a set expiration date, or forever when it has none, is the long-term type, and AWS recommends that type for exploration only.